A platform engineer has already registered her company's CI system as a trusted identity provider with Anthropic. She wants to change one setting without deleting the registration and entering everything again.

The Claude API's Update Federation Issuer endpoint handles this. A federation issuer is the record of an external OIDC identity provider that an organization trusts, and `POST /v1/organizations/federation_issuers/{federation_issuer_id}` partially updates it. The path parameter `federation_issuer_id` is the ID of the issuer to change. Every body parameter is optional, so she sends only the one she needs. The call requires an OAuth access token with the `org:admin` scope, and archived issuers cannot be updated.

```bash
curl https://api.anthropic.com/v1/organizations/federation_issuers/$FEDERATION_ISSUER_ID \
    -H 'Content-Type: application/json' \
    -H 'anthropic-version: 2026-10-21' \
    -H "Authorization: Bearer $OAUTH_TOKEN" \
    -d '{"check_jti": true}'
```